Does a customer have to bring a key in order to hold their own bucket for safety data? No. The customer of a business built on Claude can supply just the bucket, or the bucket together with a key, because the key is an optional addition. For the storage itself there are two choices, Google Cloud Storage and Amazon S3. This arrangement is the customer's own bucket in Enterprise Frontier Safeguards (EFS).